An operations engineer asks whether the resources of the company's Claude Platform organization can be managed from a program the team writes. Programmatic management of an organization's resources was opened to users in a release on November 21, 2024. The interface that Anthropic released for this purpose is called the Admin API.